**Q: I'm new to Kubernetes. If Binder Gauntlet's jobs run inside the cluster, how do my files get in and out, and does listing a folder need a whole GPU job?**

A small utility pod handles both. In Route B of Anthropic's Binder Gauntlet plugin, where each GPU step runs as a batch job, this pod mounts the same work volume that jobs see at `/work` and then simply sleeps. Small inputs go onto the volume, and small outputs come back, with `kubectl cp` run against that pod. Short CPU commands, such as listing a folder or running a scoring script over confidence files, run there through `kubectl exec`. The file `workspace.example.yaml` shows the shape of both the volume and the pod.